**The dashboard and the written review compared**

Anthropic's product-management plugin has a metrics-review skill that gives guidance on two related things: the standing product dashboard and the written review that Claude produces. The table sets them side by side. L1 metrics are the skill's main health indicators, such as retention and revenue.

| Aspect | Product dashboard | Written metrics review |
|---|---|---|
| Scorecard | The second row lists current value, change, target and status for each key L1 metric. | The scorecard is presented as a table. |
| Status | Status is one of the scorecard's fields. | Clear status indicators are required. |
| Size | Too many metrics is an anti-pattern. | The summary stays tight, so the essential story takes 30 seconds to grasp. |

Two dashboard rows show conversion and recent changes. The third row is a visual funnel that reveals drop-off stage by stage. The fourth row presents active A/B tests, plus recent feature launches and their early metrics.

For dashboards, the skill catalogs six ways to go wrong: vanity metrics, too many metrics, no comparison, stale dashboards, output dashboards, and one dashboard for all audiences. The last of these concerns readership. An executive, a product manager and an engineer each need a different view, so the skill treats a single shared dashboard as a mistake and says, "One size does not fit all."